**Should I put a time limit or probe budget on the part of my cost search that compares Claude models at various effort levels?**

It doesn't need one. In an eval-driven cost-reduction search for a Claude app, that stage is the model×effort walk: each cell is one model at one effort level, and the incumbent is the cell currently winning. The walk ends by itself when two conditions hold together. No cell you haven't probed yet projects below the incumbent's cost, and the extension trigger, the condition for extending the walk, is quiet. At that point the incumbent's model and effort setting is your result. A cheaper-projecting unprobed cell or an active trigger means the walk is still running.